**Rolling out a Claude apps gateway to Claude Code CLI users**

*Gateway is up. A few hundred devs on the Claude Code CLI. How do I connect them?*

Deploy a `managed-settings.json` file to each device. Most administrators do this through their MDM (device management) platform. The file holds Claude Code's managed settings, including the login keys `forceLoginMethod` and `forceLoginGatewayUrl`, which send each developer's `/login` to your Claude apps gateway.

One caveat applies if you already deliver settings through Group Policy on Windows or a configuration profile on macOS. Claude Code then ignores most keys in the file by default, so put all of them in that policy or profile as well.